# Code Review: A Proposed CLAUDE.md

A teammate submitted this outline of a `CLAUDE.md`, the markdown file of project instructions that Claude Code reads at session start. The full version runs to about 450 lines.

```markdown
## Commands
Build: pnpm build
Test: pnpm test

## Directory listing
- src/ holds source
- tests/ holds tests

## API reference
(300 lines describing every endpoint)

## Changelog
(release history)

## Rules
- Do not edit generated/
- Every function has a doc comment (someday)
```

**Length.** The target is a short, signal-dense file under roughly 200 lines. Claude Code loads each line into context on every request, so the excess has to go.

**Commands.** Keep these and add how to lint and how to run locally. Please confirm that each one works, since Claude will execute them.

**Directory listing.** Delete it, because the file tree already makes this obvious. Three sentences on the major pieces and how they communicate would be more useful here.

**API reference and changelog.** Remove both. Claude can read the code directly, so full API documentation does not belong, and neither does history.

**Rules.** "Do not edit `generated/`" is a hard constraint and stays. The doc-comment line is aspirational, and rules the team does not actually follow should be left out.

**Missing.** Add the conventions for naming, error handling and file layout, along with the gotchas that catch new engineers.

**After merging.** Handle the file as a living onboarding doc and not as a spec. When Claude makes the same mistake twice, a rule is missing, so add one line for it. Revise the file when the framework, test runner or lint rules change, and skim it quarterly to delete stale content, since outdated instructions do more harm than having none.